**Q: My Daily brief agent gets `not_authed` from Slack. That just means I pasted the wrong bot token, right?**

No, a wrong token produces `invalid_auth`. In the Daily brief quickstart for Claude Managed Agents, `not_authed` has two possible causes. The first is that no vault, the resource holding the credentials, is attached: `vault_ids` is empty in `deployment.md`, and re-running `agents/setup.sh` fixes it. The second is that the credential's `allowed_hosts` does not include `slack.com`.

The three Slack errors to tell apart are:

- `not_authed`: no vault attached, or `slack.com` missing from `allowed_hosts`.
- `invalid_auth`: the token is wrong.
- `not_in_channel`: the bot must be invited to the channel.